**Getting tighter citations from search results**

*We've run a RAG app on the Claude Messages API for a while, passing documents as `search_result` blocks. The citations point at big chunks of text. What do I change to make them more precise?*

Change how you divide the content. A `search_result` block holds its text in a `content` array of text blocks, and the text block is the smallest unit that can be cited: citations cover whole blocks, never a substring inside one. Splitting a result into smaller, focused blocks therefore gives Claude finer citation boundaries.

An API guide, for instance, can be sent as one block on authentication, one on rate limits and one on error handling. A citation about rate limits can then cover just that block, and its `cited_text` contains only that block's text.